Releases of a museum audio-guide writer still depend on one engineer typing `terraform apply` by hand, and they stall whenever he is away. The team wants an automated job to do it.

For the Anthropic Terraform provider on the Claude API, a pipeline authenticates through Workload Identity Federation in four steps:

1. Set up federation, which creates a service account, an issuer, and a rule.
2. Have the job write the workload's identity token to a file.
3. Write a federation profile naming the rule, service account, organization, and token file. Save it in the configuration directory as `configs/<name>.json`, for example `configs/audio-guide.json`.
4. Set `ANTHROPIC_PROFILE` to that name.

```bash
export ANTHROPIC_PROFILE=audio-guide
```

The job must not export `ANTHROPIC_API_KEY` or `ANTHROPIC_AUTH_TOKEN`. Either one would silently win over the profile unless the provider block sets `profile`.